**The `send_to_user` tool with async tools**

A `send_to_user` tool is a tool that an application gives Claude for sending the user a message. It is useful with async tools on the Claude Messages API, where slow calls are answered with `status: "running"` and their results arrive later. Claude can report on one call and then call `wait`, the tool for pausing until a result arrives, for a different call. The report is then text before a tool call, which some models can return as a `thinking` block instead of a `text` block. The `send_to_user` pattern isn't specific to one model.